A name or option seen in a colleague's refusal-handling code should be checked before reuse if that code was written with a Claude SDK in another language. The component involved varies by language, so Anthropic records its names and options SDK by SDK and documents its retry rules with them. That component is the client-side fallback middleware, which performs fallback for refused requests from within the Claude SDKs.